Checking the setup guide comes first, because as of the November 5, 2026 beta announcement some parent organizations and some organizations were not yet eligible. A parent organization represents a company across its Claude Enterprise and Claude Platform organizations. The process is a proposal followed by approval: one eligible admin of any organization beneath the parent visits admin.claude.com to propose parent organization admins, and eligible admins of any remaining organizations approve. This is how a company starts using Claude's centralized management.